**A hostname that points at a private network fails differently from a private IP**

Type a domain name that resolves to a private address into the Inference hooks endpoint form, run the test, and the label is the same one used for DNS, TLS handshake and connection failures: "Transport error". Type a private or internal IP address directly, or an IPv6 address, or `localhost`, and **Test connection** answers "Private or internal IP" instead. Both outcomes can appear when a Claude Enterprise organization tests its AI security server.